Teachers at a rural school report that their old laptops run hot and lag during embedded video lessons, and some can't see the grid of student faces. The school's one developer wants to know what she can change.

High CPU usage and gallery view availability are common Zoom Meeting SDK questions, according to the Zoom plugin in Anthropic's knowledge-work-plugins repository. Its reference "Forum-Derived Top Questions (Meeting SDK)" offers three steps for performance and low-end devices. First, reduce the number of subscribed video streams or lower quality, where that is supported. Second, in Component View (the npm integration using `ZoomMtgEmbedded`), make sure unnecessary DOM or video elements aren't being rendered. Third, confirm the device and browser constraints, since some behavior is expected. On these laptops, part of what teachers see may fall under that third point.